Where a jurisdiction requires a job posting to show a salary range, an offer review has to confirm that the salary offered falls inside the posted range. Claude is told to find out whether such a requirement applies by researching the rule as it currently stands, with recent amendments and new enforcement guidance included. That test is the pay-transparency item in Step 4 of hiring-review, a skill in Anthropic's employment-legal plugin in the claude-for-legal repository.